# Briefing: Reading Participant State in the Zoom Video SDK for Web

An app built on the Zoom Video SDK for Web learns who is in a session, and what each person is doing, from `client.getAllUser()`. The Zoom plugin's Video SDK Web reference lists five properties on each participant object:

- `userId`: the unique ID of the user
- `displayName`: the name shown for the user
- `bVideoOn`: a boolean that says whether video is enabled
- `muted`: a boolean that says whether audio is muted
- `audio`: `''`, `'computer'` or `'phone'`

**When to re-read the list.** The `user-updated` event announces changes to a participant's state, muting and video among them. Its handler should check the participants again:

```javascript
client.on('user-updated', (payload) => {
  const users = client.getAllUser();
});
```

**Using the list after a late join.** To show videos already running in the session, the reference's pattern pauses roughly 500 ms after joining and then walks the list. A user qualifies if `user.bVideoOn` is true and `user.userId` is not the local ID from `client.getCurrentUserInfo().userId`. For each such user the app calls `stream.attachVideo(user.userId, VideoQuality.Video_360P)` and appends the element to that user's container.

**Camera changes in React.** Other participants' cameras turning on and off are reported by `peer-video-state-change`. The reference's React pattern handles that event in its own `useEffect`, with `[client, stream]` as dependencies. It registers `client.on('peer-video-state-change', handleVideoChange)`, where `handleVideoChange` attaches video when the payload's `action` is `'Start'` and detaches it otherwise. The effect's cleanup is `() => client.off('peer-video-state-change', handleVideoChange)`.